Marcus runs events for a cycling brand. In a one-to-one Slack chat, he asked Claude to write a race-day announcement for the public channel #community-rides, okayed the draft, and later saw that Claude had become a member there. He only remembers agreeing to the wording.

That is how **Approve and post** works in Claude Tag, the product that puts Claude in Slack. When Claude drafts a message in a direct message for a public channel it isn't a member of, and the member selects **Approve and post**, two things happen: Claude posts the message in the channel the member named, and it joins that channel.

Slack's audit log shows the join as the Claude app with no inviter, because Claude uses its own `channels:join` permission and the button selection isn't logged. If Claude shouldn't stay after the announcement, Marcus can run `/remove @Claude` in the channel.